**Which classes does a console-tracing PHP file need?**

Printing the Anthropic PHP SDK's OpenTelemetry spans to the console involves six jobs, each with its own class. Exporting to the console uses `OpenTelemetry\SDK\Trace\SpanExporter\ConsoleSpanExporterFactory`. Processing spans uses `OpenTelemetry\SDK\Trace\SpanProcessor\SimpleSpanProcessor`. The provider is `OpenTelemetry\SDK\Trace\TracerProvider`, and global registration goes through `OpenTelemetry\SDK\Sdk`. Trace context propagation relies on `OpenTelemetry\API\Trace\Propagation\TraceContextPropagator`. Calling the Claude API takes `Anthropic\Client`.

```php
use OpenTelemetry\SDK\Trace\SpanExporter\ConsoleSpanExporterFactory;
use OpenTelemetry\SDK\Trace\SpanProcessor\SimpleSpanProcessor;
use OpenTelemetry\SDK\Trace\TracerProvider;
use OpenTelemetry\SDK\Sdk;
use OpenTelemetry\API\Trace\Propagation\TraceContextPropagator;
use Anthropic\Client;
```